Lucía, a bookkeeper, added her long month-end reconciliation checklist to her custom instructions in Claude. The checklist now applies when she asks for dinner ideas or help with a birthday message, where it has no purpose.

The reason lies in how the two features are scoped. Custom instructions apply broadly to all of a user's conversations with Claude. They suit preferences that she wants in effect everywhere.

Skills are folders of instructions, scripts, and resources that Claude loads dynamically. They are task-specific and load only when relevant, which makes them the better choice for specialized workflows. Lucía can move the reconciliation checklist into a skill, written as Markdown instructions, and keep only her general preferences in custom instructions. The checklist then loads when a task calls for it. She needs code execution enabled to use skills.